**With programmatic tool calling on the Claude API, I see a `code_execution` call with no result plus a client `tool_use` block. I read that as a deferred server tool that hasn't started. Correct?**

The shape looks the same, but the meaning differs. In programmatic tool calling, the client `tool_use` block is issued by code running inside the `code_execution` tool, not by Claude directly. Its `caller` field names the `code_execution` block responsible.

That code has already begun and is paused, waiting on you. Send a user message with your `tool_result` blocks, and pass back the `id` from the response's `container` field. Execution then resumes. The result block for `code_execution` arrives only when the code finishes, so you may go through more than one round of tool results first.